When @Claude fails an access probe in a Slack thread, the user is probably in a channel that the access bundle (the Owner-provisioned service-account credentials) does not cover. Who is asking does not decide the result; the channel does. This also affects the On-Call Kit's optional weather routine, which needs its posting channel and the Slack canvas containing its report page both within the bundle's scope. The kit's TAG-SETUP.md states the Claude Tag rule as "Access follows the channel, not the person."